**Environment variables and MCP tools from a Claude Code mod**

*Two quick ones: how do I get at env vars without Node's APIs, and can a mod invoke an MCP tool directly?*

Both go through the mods API, the `$` object that Claude Code passes to every hook. For environment variables, the `$.env` namespace has `get` to read one and `set` to assign one. Write the variable's name as a string literal in the call, not as a value you compute or hold in a variable. For MCP (Model Context Protocol), yes: the `$.mcp` namespace has `call`, which calls a tool on an MCP server that is connected.